**Choosing the language and numbering lines in a mod's code listing**

A Claude Code mod has two ways to settle which language a code listing is in. It can state the language by name in the `language` prop, or it can hand over a `path` and let Claude Code infer the language from it. To number the lines from a chosen value, the mod sets `startLine`. All three props belong to the `Code` element. Here, in JavaScript, the first line is numbered 10:

```javascript
Code({
  language: 'javascript',
  startLine: 10,
  source: "const name = 'mods'\nconsole.log('hello ' + name)",
})
```

The VS Code extension omits the numbers and colors and shows plain text.